Referees in an amateur football league use an app that answers questions from one long set of league regulations, sent in full with every request. The developer wants to reuse work between calls and first considers caching the source references from earlier answers.

In the Claude API, citation blocks generated in responses can't be cached directly, but the documents they point to can. Prompt caching works with citations when `cache_control` is placed on the top-level `document` block. With the Python SDK:

```python
response = client.messages.create(
    model="claude-opus-5-6",
    max_tokens=1024,
    messages=[{
        "role": "user",
        "content": [
            {
                "type": "document",
                "source": {"type": "text", "media_type": "text/plain", "data": regulations},
                "citations": {"enabled": True},
                "cache_control": {"type": "ephemeral"},
            },
            {"type": "text", "text": "How many substitutions are allowed?"},
        ],
    }],
)
```

The document must reach the minimum cacheable length. Later requests with the same regulations benefit from the cached content and can still return cited answers.